The `vsql-extension-builder` workflow in the VillageSQL Skills plugin for Claude produces tracked artifacts in each of its phases as it builds a VillageSQL (MySQL) extension. These artifacts are architecture docs, limitation logs, acceptance criteria and test output. The plugin's marketplace listing gives the purpose of tracking them: nothing is lost between steps.